**Printing text is working, but now I need to react to different things in the stream, such as a block finishing. How do I tell events apart in the Anthropic Ruby SDK?**

Iterate over the `MessageStream` with `stream.each` and match each event against classes in the `Anthropic::Streaming` namespace using `case`. With `anthropic` as your client:

```ruby
stream = anthropic.messages.stream(
  max_tokens: 1024,
  messages: [{role: :user, content: "Say hello there!"}],
  model: :"claude-sonnet-5-6"
)

stream.each do |event|
  case event
  when Anthropic::Streaming::TextEvent
    print(event.text)
  when Anthropic::Streaming::ContentBlockStopEvent
    print("\n\ncontent block finished accumulating #{event.content_block}")
  end
end
```

`TextEvent` carries new text in `event.text`, and `ContentBlockStopEvent` carries the accumulated block in `event.content_block`. The event types that the Ruby SDK documents for this helper are only the ones it extends. They are not the full list of events that the API returns.